During a planning call, a product manager says a Model Context Protocol (MCP) document is "Final, so it's been replaced." An engineer answers that Final means a proposal has moved forward. They are each thinking of a different kind of document.

SEP-2596, the MCP feature lifecycle policy created on 2026-04-17, points out that the word carries two senses. A specification revision is Final when a later revision supersedes it, per the MCP versioning guide, which defines the Draft, Current and Final lifecycle. A SEP, a proposal such as SEP-2596 itself, reaches Final when its status advances per the SEP guidelines.

The team should ask which object the word describes. Where context leaves it unclear, SEP-2596 writes "the SEP reaches Final" or "Final revision" explicitly, and the product manager can borrow those two phrases for the meeting notes.